Interleaved thinking removes a limit on when Claude can reason during a turn with tools. In its absence, Claude thinks a single time, at the start of the turn. Once it is active on a supported Claude Platform model such as Claude Fable 5.2, every tool result opens another opportunity. Claude can use that opportunity ahead of the next tool call or ahead of its final answer. These are opportunities only, and Claude does not have to think after every result.